For a trial week, a construction-scheduling agent should see both its familiar crew notes and the newly reorganized version, and then move to the new version alone.

Claude Managed Agents supports both setups. The new version comes from a dream, a job in research preview on the Claude API that rebuilds a memory store from an existing store and past sessions. Its output store can be attached to future sessions in place of the input store or alongside it. When the dream is `completed`, find the `outputs` entry of type `"memory_store"` and pass its ID as a session resource. In the Python SDK:

```python
output_store_id = next(
    output.memory_store_id for output in dream.outputs if output.type == "memory_store"
)

session = client.beta.sessions.create(
    agent=agent_id,
    environment_id=environment_id,
    resources=[
        {"type": "memory_store", "memory_store_id": output_store_id},
    ],
)
```

This code attaches the output alone. During the trial week, add a second `memory_store` entry carrying the input store's ID.